**Context editing and server-side compaction are not edits**

Server-side context editing (tool-result clearing and thinking clearing) and server-side compaction are Claude API features that reduce content already present in a conversation. Neither counts as an edit under preserved thinking, the check on models such as Claude Mythos 5.2 that binds `thinking` blocks to the conversation that produced them. The check compares the conversation as the client sent it. Trimming performed by the client changes what is sent, so it does count and costs the reasoning after that point.